**Stopping a batch before it finishes in the Claude API**

As long as processing has not ended, a batch of Message creation requests in the Claude API can still be called off, at any point up to that moment. The client does so by adding `/cancel` to the batch's path and sending a `POST`, as shown below with `{message_batch_id}` standing for the batch's identifier. The endpoint that handles this is named Cancel a Message Batch.

```
POST /v1/messages/batches/{message_batch_id}/cancel
```